**Q: Our MCP server sits behind OAuth. If I load test with lots of connections in the MCP Inspector, do I have to log in for each one? And is there anything about tokens I should watch for on a long run?**

**A:** No separate logins are needed. The extra connections opened by `--load-connections` reuse the first connection's OAuth token and never start a sign-in of their own.

Token refresh is the thing to watch. Against a server that rotates refresh tokens, two connections may try to refresh an expired token at the same moment, and a refresh can be lost. That loss shows up as call errors. If errors appear around the time a token expires, consider a lost refresh before blaming the tool under test.